**Where edits, commands, and git operations run in an SSH remote session**

When a user works on code kept on a build box through Claude Desktop on third-party (3P) 1.40609.0 or later, all reads, edits, shell commands, and git operations happen on that box, inside the directory the user selected there. They are carried out by the Claude Code engine on the host, which runs under the managed configuration's policy and uses an inference credential from Claude Desktop when one is passed. The piece that launches the engine with these inputs is the remote server.